**Archiving and deleting: two permanent operations compared**

Removing a Claude Platform user profile, the record an organization creates for one end customer, can involve two separate operations. Neither can be reversed, and each leaves something behind.

The first is archiving a workspace. It becomes necessary when the user profile is attached to a workspace, because the API answers `DELETE /v1/user_profiles/{id}` with a `400` until every workspace with that profile attached is archived. Archiving is done through the Admin API, which needs admin access, or in the Claude Console. It halts all requests through the workspace and ends your access to its files and batch results. It does not delete those files or message batch results, and afterward you can't download or delete them. Retrieve what you still need and delete what you have to erase while the workspace is still active.

The second is the profile delete itself, `client.user_profiles.delete(profile_id)` in the Python SDK. Send it through a workspace that isn't archived. Should the API still return a `400`, follow the message, which can state how long to wait before retrying.

| | Archive a workspace | Delete a user profile |
| --- | --- | --- |
| What ends | Requests through the workspace, and access to its files and batch results | The profile and the details you supplied, including `name`, `external_user_details` and `metadata` |
| What remains | The files and message batch results | Anthropic's trust and safety records about that ID, plus your workspaces and their stored data |
| Reversible | No | No |

One trace survives both operations: each archived workspace keeps showing the deleted ID in its `user_profile_id` field, and you can't clear that field.